A developer maintaining point-of-sale software needs Claude to work on a remote Windows build server. Her company connects Claude Desktop to Claude Platform on AWS, and she asks the administrator which kind of credential lets her open a Code session on that server over SSH.

For Code sessions on a Windows SSH host, the method to use is an API key or a helper script. An API key is stored in the configuration; a helper script sits on each device and prints the key. Without a launcher, Claude Desktop passes that key to the SSH host, where the same user account or a root user can get it. The administrator should therefore prefer a helper script that prints a short-term key, and add the server to `sshHostAllowlist` only if it is trusted.